**Beginner question: do I have to use the server-side beta to recover from a Claude Opus 5.6 refusal? And where does "fallback credit" come in?**

Server-side fallback (beta) is only one of two approaches. The other is client-side fallback, where the retry on another model happens on your side of the API. You can do it with the SDK middleware, or you can write the retry yourself, triggered when a response has `stop_reason: "refusal"`. Fallback credit is a beta feature, and it applies to the permitted fallback models. For Claude Opus 5.6 those are `claude-opus-5-5`, `claude-opus-5`, and `claude-opus-4-8`, so pick the target of your client-side retry from those three if you want the credit to apply.